**Telling when one agent is no longer enough**

A team deciding whether one agent still suffices can check three things: whether the agent is nearing its context limits, whether it has too many tools to manage, and whether its work divides into subtasks that can run in parallel. Any of these indicates the single agent has been outgrown, according to Anthropic. The thresholds are expected to move as models improve, so Anthropic presents them as practical guidelines and not fundamental constraints in its January 23, 2026 article "Building multi-agent systems: When and how to use them."